# Impact assessment: narrowing a workspace's `allowed_inference_geos` list

**Proposed change.** A workspace administrator plans to remove `"global"` from the workspace's `allowed_inference_geos` list. This assessment covers agents in Claude Managed Agents (beta), whose `model` object can carry an `inference_geo` pin of `"us"` or `"global"`.

**When the list is enforced.** The API tests a pin against the list at three moments: when the pin is set, when a session is created from the agent, and on every turn of the session. Earlier approval grants no exemption, because workspaces count on these checks for compliance and data residency.

| Agent | Effect after the change |
| --- | --- |
| Pinned to `"global"` | No new sessions can be created, and sessions already running refuse further turns |
| Pinned to `"us"` | The pin remains allowed while `"us"` stays on the list |
| No pin | Each model request follows the workspace's default inference geo at the time it is served |

**Remediation for agents pinned to `"global"`.** Update each agent's `model` object, for example:

```json
{"id": "claude-opus-5-6", "inference_geo": "us"}
```

**Added constraint for multiagent setups.** An agent with a `multiagent` configuration hands work to other agents, listed in `predefined_agents` under `subagents` and under `workflows` (`predefinedAgents` in Java and PHP, `PredefinedAgents` in C# and Go). The agent and everything in those lists must share one pin, or none of them may be pinned. Plan the change for the whole group, because a mix of `"us"` and `"global"`, or of pinned and unpinned agents, breaks that rule.

**Risk.** Giving a pin to a currently unpinned agent depends on its model. If that model doesn't support `inference_geo`, setting the field returns a 400 error, so check model support for every agent in a group before choosing to pin it.